A secondhand record shop catalogs album covers with Claude, passing some as web links and others as earlier uploads. The owner now plans to move the tool to a cloud provider, and the image code may not carry over unchanged.

Amazon Bedrock, Amazon Bedrock (bedrock-runtime) and Claude Models on Google Cloud (Google managed) accept only base64 image sources. Any `image` block whose source has `"type": "url"` or the Files API's `"type": "file"` has to be rewritten to embed the encoded cover:

```python
{
    "type": "image",
    "source": {
        "type": "base64",
        "media_type": "image/png",
        "data": cover_data,  # base64-encoded string
    },
}
```

Size needs a check as well. All three platforms allow a smaller request size, and the two Bedrock platforms limit each image to 5 MB, counted in base64-encoded form. Large cover scans should be tested against both limits before the move.